The runbook at a wholesale florist carries a handwritten reminder: whenever one of the containers linking the delivery planner to claude.ai is restarted, remember to restart its partner too.

For an MCP tunnel in Claude Enterprise, the reference Docker Compose file already records that relationship. The `tunnel-client` service, which connects to the tunnel, declares a dependency on the stack's proxy, `mcp-proxy`:

```yaml
tunnel-client:
  depends_on:
    mcp-proxy: {condition: service_started, restart: true}
```

Two behaviors follow. Compose stops the client before it stops the proxy, and Compose restarts the client together with the proxy. The florist's engineer keeps this entry intact when adapting `docker-compose.yaml` and lets Compose handle the order. The deployment requires a Linux host or VM with Docker Compose 2.24 or later.